Computer use in Claude Cowork means that Claude clicks, types, and navigates the user's screen directly. It works on macOS and Windows but not on Linux, and it needs Claude Desktop to be open. Pro, Max, and Ultra plans include it. On Team and Enterprise plans, computer use is in beta and works once an owner turns it on, and some of these organizations don't have it.